`/ip-legal:matter-workspace` is the command of the matter-workspace skill in the ip-legal plugin of Anthropic's claude-for-legal repository. Its argument hint is shown here, where a slug is a matter's short name:

```
<new | list | switch | close | none> [slug]
```

`new <slug>` runs a short intake and creates a matter workspace. `list` shows matters with their status and an active flag. `switch <slug>` sets the active matter, `close <slug>` archives a matter, and `none` detaches from any active matter so that work continues at practice level only.